**Q: What's Anthropic's argument that Claude helps with government technical debt?**

It starts from a claim about budgets: Anthropic says most government IT spending goes toward keeping old systems running. Against that, the company says Claude can read legacy codebases, document them, and rewrite them in modern languages. Anthropic names two results it expects from this. Modernization work that had stalled starts moving again, and budgets shift away from maintenance toward new outcomes. On Anthropic's Claude for government page this appears under the heading "Retire technical debt and legacy O&M". Both the spending claim and the expected results are Anthropic's own statements.